A hobbyist runs a beekeeping advice app on a tight budget. Hive-care answers from the Claude API take a long time to finish, and the only remedy he has heard of is fast mode, the `speed` field that gives faster output at a higher price.

Two changes act on the same part of the wait, the time spent writing output, without adding cost. Both reduce how many output tokens Claude writes. An output shape, described in the prompt and ideally with an example, stops the narration on the way to the answer. A lower effort level, the setting for how many tokens Claude spends on thinking, text and tool calls, shortens each call.

Neither is free of risk. A shape can cut content the answer needs, and lower effort trades away some capability. They need testing on the eval as much as fast mode does.